**When tested code beats generated code in a skill**

Some jobs inside a Claude Code skill are more reliable when handled by code that has already been tested than by code generated on the spot. The same approach suits a data transformation that has to come out consistently, and it suits validating an environment. For all three needs, the fitting tool in an Agent Skill is a script in the skill directory, which SKILL.md tells Claude to run.